Paying for turns that get thrown away is what happens when a Claude API output cap is set too tight in the hope of saving money. The model has no view of the cap and works as it otherwise would. Trying again under an unchanged limit mostly fails a second time, while raising the limit means paying for the lost attempt as well. The cap in question is `max_tokens`. The control suited to cutting cost is the effort parameter, because the model can see it.